The MCP SDK Working Group looks after the roster of official Model Context Protocol (MCP) SDKs by evaluating two kinds of proposal: adding a new official SDK and retiring an existing one. The group cannot settle either kind alone. A change to the roster needs consensus within the working group first, and then approval from the MCP Core Maintainers.